To give `claude-opus-5-6` all the tools of a remote Model Context Protocol (MCP) server with default settings, a Python program defines the server, adds a minimal toolset that repeats the server's name, and lists a beta value.

```python
client = anthropic.Anthropic()

server = {
    "type": "url",
    "url": "https://example-server.modelcontextprotocol.io/sse",
    "name": "example-mcp",
    "authorization_token": "YOUR_TOKEN",
}

response = client.beta.messages.create(
    model="claude-opus-5-6",
    max_tokens=1000,
    messages=[{"role": "user", "content": "What tools do you have available?"}],
    mcp_servers=[server],
    tools=[{"type": "mcp_toolset", "mcp_server_name": "example-mcp"}],
    betas=["mcp-client-2025-11-20"],
)
```

No per-tool settings appear, so nothing is filtered out. This is the basic use of the Messages API's beta MCP connector.